**One call to the Claude API came back showing four separate web searches. I only sent one request. Is something retrying behind my back?**

Nothing is retrying. `web_search` is a server-executed tool, meaning Anthropic runs it, and server-executed tools have their own loop inside Anthropic's infrastructure. Within your single request, Claude can search, read what came back, decide whether another search is needed, and keep iterating until it has enough to answer. Your application takes no part in those steps. The same applies to `code_execution`, which may run several times before you get a response. The `server_tool_use` blocks you see record what ran. The loop can return to you early if it pauses at its iteration limit or if the turn also calls a client tool.